**Q: I operate Claude Code self-hosted runners. Am I right that they'll start warning me about a month before the environment secret expires?**

Correct, as of Claude Code 2.1.346. The self-hosted runner logs a daily warning beginning 30 days before the environment secret expires, and the release added a metric with the secret's expiry time.

Two other runner additions arrived in that version. Each runner's `/metrics` now includes `claude_code_self_hosted_runner_session_queue_wait_seconds`, which reports how long sessions waited for a runner. There is also a new log line that says what to do when a session can't start because git has no credentials.